Calling `resp.ToParam()` converts a Claude Go SDK response from `Message` to `MessageParam`, the type that the conversation history is made of, in one step. In a manual tool loop the call belongs right after the error check on the request, ahead of any code that processes the tool calls in that reply.

```go
if err != nil {
    log.Fatal(err)
}
messages = append(messages, resp.ToParam())
```

With this placement, the assistant reply is already in `messages` when the tool results are added after it.